File backups, in an integration of the Claude API's text editor tool (`str_replace_based_edit_tool`), are copies that the developer's application makes before it allows Claude to edit a file. The application implements this itself. The practice matters most for important or production code. Location is part of the guidance too: the directory that stores the copies should sit outside the directories that Claude is able to edit.